On Monday a plant general manager read a provisional recommendation to bid on a run of pump housings. By Thursday the customer has answered the open questions, and the answers tip the recommendation to no-bid. He has already mentioned the job to his production lead and needs to notice the reversal.

The `customer-inquiry-intake` skill in the Claude for Manufacturing plugin, which reads requests for quote and recommends bid or no-bid, addresses this case. When answers flip the recommendation, it tells Claude to re-score and say plainly that the recommendation changed and why. The skill's reasoning is that "a recommendation that silently reverses between readings is worse than either version."

Thursday's reply therefore states that Monday's bid is now a no-bid and names the answer that moved it. It remains a recommendation for the estimator to confirm.